Anyone looking for complete documentation on connecting Claude to a Merchkit product catalog is pointed to https://docs.merchkit.com/developers/mcp. That URL is labeled "Full documentation" in the Claude marketplace listing for the Merchkit plugin, which describes Merchkit as an AI-Native product catalog built for agentic commerce.